**An agent with no tie to your servers and one host to reach**

Take an agent that only has to read your help center and has no tool bound to machines you operate. Nothing calls for self-hosting here, so the cloud sandbox is the recommended home for it on Claude Managed Agents (beta). Only a requirement to run tools on infrastructure you control would point to a self-hosted sandbox. To allow the help center host and no others, give the environment a `networking.type` of `limited` and list that single host.